Complaints about a hotel concierge bot began some time last month, and the developer has been reconstructing its past configurations from a spreadsheet that teammates sometimes forgot to fill in.

Claude Managed Agents (beta) exposes an agent's versions directly, through a sub-resource of agents. In Python and TypeScript the call is:

```python
client.beta.agents.versions.list(...)
```

The Go SDK spells it `client.Beta.Agents.Versions.List`. Listing is the only method on agent versions; there is no `retrieve`, `update` or `delete` at that level, so a history screen is built from the list result.

Once the developer has picked an earlier version to compare, a test session can be pinned to it. The `agent` field on session create accepts a pinned reference of the form `{type: "agent", id, version}`, whereas a bare string such as `agent="agent_abc123"` uses the latest version.